**I'm positioning a stamp with the pdf-viewer plugin and figured that Y is measured up from the bottom of the page and that pages count from 0. Correct?**

Neither holds. In the view-pdf skill from Anthropic's anthropics/knowledge-work-plugins repository, the origin is the top-left corner and Y increases downward. Coordinates are PDF points, each 1/72 inch, and a US Letter page measures 612×792 points. Pages are 1-indexed.

Every annotation needs three properties: an `id` (a unique string), a `type` and a `page`. This stamp sits on the first page, one inch from the left edge and one inch from the top:

```json
{"id": "stamp-1", "type": "stamp", "page": 1, "x": 72, "y": 72, "label": "APPROVED"}
```